**My research agent turned out to need a site that's missing from its allowlist. If I fix the list now, does it last one turn or longer?**

It lasts for the rest of that session. Claude Managed Agents lets you change per-tool web settings, such as `allowed_domains` and `blocked_domains`, on an existing session with `sessions.update()`. Wait until the session is `idle`, or interrupt it if it is `running`.

These settings travel inside `agent.tools`, which is replaced in full. Fetch the session, edit the domain list and send everything back, keeping the toolset's `default_config` and `configs` and each custom tool's `permission_policy`. Otherwise the policy reverts to `always_allow` and the web tools come back on. The edit is local to the session, so the stored agent keeps its original domain lists.